`client.beta.organization.users.list(...)` is one accessor chain in two SDKs, Python and Ruby, for listing members through the Claude Admin API. The argument syntax differs, and so does the way to reach later pages.

```python
for user in client.beta.organization.users.list(limit=10):
    print(user.id)
```

```ruby
client.beta.organization.users.list(limit: 10).auto_paging_each do |user|
  # ...
end
```

Python's iterator fetches more pages unprompted. Ruby needs `.auto_paging_each` for that, and reading `.data` on the result gives a single page.